**I'm building a dashboard and want to show the connector's name plus who resolved the request. Are those in the response, and how are they nested?**

Both are there. In the example response from the Get Connector Request endpoint (beta Connectors API, Claude Enterprise only), two nested objects carry them:

```json
"directory_connector": {
  "id": "id",
  "description": "description",
  "directory_url": "directory_url",
  "name": "name",
  "type": "directory_connector",
  "url": "url"
},
"resolved_by": {
  "email_address": "email_address",
  "name": "name",
  "type": "user_actor",
  "user_id": "user_id"
}
```

Read `directory_connector.name` for the connector, alongside its `id`, `description`, `directory_url` and `url`. For the person, `resolved_by` gives `name`, `email_address` and `user_id`, with `type` shown as `"user_actor"`.